The `tres-wallets-upload` skill in the TRES Finance plugin for Claude Code includes a rule for normalising network names read from a CSV. When a name is lowercase or mixed-case, as in `tezos` or `Ethereum`, Claude is to uppercase it and fuzzy-match it to the nearest valid value of `ParentPlatform`, the TRES enum of platforms. The change is not made silently: the skill calls for a warning banner in the preview that notes the normalisation and asks the user to confirm it.